**Pilot conditions compared with two planning tools from the Anthropic and Accenture guide**

Anthropic's article "Deploying AI from pilot to production" (September 14, 2026) argues that AI pilots do not represent the conditions under which AI programs run in production, because pilots are designed for success. It describes three features of a pilot.

| Feature | How Anthropic describes it in a pilot |
|---|---|
| Team | Handpicked, often for enthusiasm and capability |
| Work | A defined scope with clear timelines |
| Budget | Often protected, and insulated from normal organizational dynamics |

The guide that Anthropic wrote with Accenture, which the article introduces, offers tools for planning the move to production. Two of them differ in the question they answer.

**What job will the AI do, and what will it cost?** The guide defines the job in four parts: the user, the task, the output and a measurable quality threshold. It also provides a lightweight total cost of ownership model to build before the pilot.

**How much human review does each output get?** The guide's oversight model has four tiers, named automated, sampled, reviewed and advisory. The model matches human review to the risk of each output, and it gives example tasks and a review cadence for every tier.

Both tools have four elements, but the elements work differently. The four parts of the job definition together describe one job. The four oversight tiers are options, and the risk of an output determines the review it is matched with.